A nightly job at a logistics company tidies the carrier notes that its dispatch agent keeps. Now and then the save fails with `409` and `memory_precondition_failed_error`, and the job's generic retry wrapper resends the identical request with the old hash.

The notes are a memory in a Claude Managed Agents memory store, a persistent collection of text documents (public beta). The job calls `memories.update` with a `content_sha256` precondition, and this error means the supplied hash does not match the memory's current content. The fix is to re-read the memory and retry against the fresh state. In the Python SDK, each attempt starts with a new read:

```python
mem = client.beta.memory_stores.memories.retrieve(memory_id, memory_store_id=store.id)
client.beta.memory_stores.memories.update(
    mem.id,
    memory_store_id=store.id,
    content=mem.content.strip(),
    precondition={"type": "content_sha256", "content_sha256": mem.content_sha256},
)
```

The edit is then applied to the latest text, which keeps the other writer's change.